**Thinking bound to a compaction block**

Thinking produced after a compaction block is in place is bound to that block, in the Claude API compaction beta (`compact-2026-09-04`) on models with preserved thinking such as claude-fable-5-2. Compactions that ran before the thinking existed don't count against it. The thinking stays valid through later compactions that meet the conditions: a model with preserved thinking runs them, kept turns directly follow the summarized messages unchanged, and `system` and `tools` stay the same.